# Lookup table: Claude Haiku 4.5 request patterns that get a 400 from Claude Haiku 5.5

Four patterns found in Messages API code written for Claude Haiku 4.5 return a 400 error once `model` becomes `claude-haiku-5-5`. Match the rejected request against the left column.

| The request contains | Send this instead |
| --- | --- |
| `thinking: {"type": "enabled", "budget_tokens": N}` | `thinking: {"type": "adaptive"}`, with `output_config.effort` setting the amount of thinking |
| An assistant turn as the last item in `messages` | A user turn as the last item |
| The `computer_20250124` tool | The `computer_toolset_20260801` toolset |
| The `fine-grained-tool-streaming-2025-05-14` beta header together with a toolset entry | No header, plus `eager_input_streaming: true` on each user-defined tool that needs fine-grained streaming |

**Row 1.** A fixed thinking budget such as `"budget_tokens": 8000` is not accepted by Claude Haiku 5.5. The migrated fields look like this:

```json
{
  "thinking": { "type": "adaptive" },
  "output_config": { "effort": "medium" }
}
```

**Row 2.** A closing assistant turn that the model continues is called a prefill. Claude Haiku 4.5 takes one when thinking is off. Disabling thinking does not help on Claude Haiku 5.5, which rejects the prefill either way.

**Row 3.** `computer_20250124` is the computer use tool that Claude Haiku 4.5 supports. Amazon Bedrock offers a second replacement: there, Claude Haiku 5.5 also accepts `computer_20251124` when the request carries the `computer-use-2025-11-24` beta header.

**Row 4.** This error comes from the pairing of the header with a toolset entry such as `computer_toolset_20260801`. Fixing row 3 by adopting the toolset can therefore expose row 4 if the header is still being sent.